**Tertiary/exploratory objectives and endpoints (NIH/FDA clinical protocol template)**

Tertiary/exploratory objectives, in the NIH/FDA clinical protocol template of Anthropic's anthropics/healthcare clinical-trial-protocol skill, serve as a basis for explaining or supporting findings of primary analyses and for suggesting further hypotheses for later research. The template says exploratory endpoints should be specified. They may include clinically important events expected to occur too infrequently to show a treatment effect, or endpoints thought for other reasons to be less likely to show an effect but included to explore new hypotheses.